**Code review: an MCP server's task handlers, checked against SEP-2663**

The server implements the Model Context Protocol (MCP) Tasks Extension, in which a task is an asynchronous handle returned for `tools/call`. Comments refer to SEP-2663 (created 2026-04-27), a Final proposal kept as a record; the current MCP specification has authority.

**1. Finished tasks lack their payload.** The `tasks/get` handler returns `status: "completed"` with no `result` field. A completed task MUST include `result` with the final result. Likewise, `failed` needs the execution error and `input_required` needs `inputRequests`. Only `working` and `cancelled` add nothing.

**2. The update acknowledgement carries task state.** The handler sends this:

```json
{
  "jsonrpc": "2.0",
  "id": 4,
  "result": { "resultType": "task", "status": "working" }
}
```

A successful `tasks/update` MUST be acknowledged with an empty result (`UpdateTaskResult = Result`) whose `resultType` is `"complete"`:

```json
{
  "jsonrpc": "2.0",
  "id": 4,
  "result": { "resultType": "complete" }
}
```

The handler also need not wait for the visible status to change, since the acknowledgement MAY precede it.

**3. Every prompt uses the key `confirm`.** Keys in `inputRequests` MUST be unique over a task's lifetime. Reusing an answered key, or using one key for two distinct requests, is forbidden because a response could no longer be tied to the request the client meant.

**4. Repeated answers are rejected.** Entries in `inputResponses` whose keys were never issued, were already answered, or were superseded SHOULD be ignored.

**5. Unknown tasks are acknowledged.** A `taskId` that matches no known task SHOULD produce a JSON-RPC error.

**6. Partial answers are accepted.** No change is needed. A server MAY take a strict subset of the outstanding keys.